**Just completed the Anthropic organization form for Claude Platform on AWS. What changes in the AWS Console, and what am I supposed to do next?**

The Claude Platform on AWS service page gains a sidebar with four entries: **Home**, **API keys**, **Quickstart**, and **Workspaces**. The AWS Console also prompts you to create a workspace, and that is your next step.

After creating it, write down the workspace ID. You can recognize it by its shape: the prefix `wrkspc_` followed by an alphanumeric identifier. Two places show it. One is **Workspaces** on the Claude Platform on AWS service page in the AWS Console, and the other is the Claude Console. Either location works, so you can note the ID before your first Claude Console sign-in.